After a merger, a weather-data company has one engineering group on AWS and another on Google Cloud. Both want a forecast-checking agent to run its shell commands on their own servers, and they plan to generate an environment key in the Console for each.

The feature is Claude Managed Agents with a self-hosted environment (`config.type: "self_hosted"`), where a worker process that you operate picks up work and executes the tools. It is supported on Claude Platform on AWS and on Claude Models on Google Cloud (Anthropic managed). The key plan fails, however, because Console-generated environment keys work on neither platform.

The AWS group's worker authenticates with AWS IAM (SigV4) or with an API key generated in the AWS Console. The Google Cloud group's worker authenticates with Google Cloud credentials, and the group has to write that worker itself, since the pre-built workers don't support that platform.